If `find_installed_cli()` can see the developer's real `claude` binary during a test of the claude-agent-sdk-python build scripts, that binary can be copied into `src/claude_agent_sdk/_bundled/`. Preventing this is the reason the scripts are driven under `env -i` with an isolated `HOME`. The same setup places stub `curl`, `bash` and `powershell` programs on a temp `PATH` in place of the real installer tools. The repository's verify skill, at `.claude/skills/verify/SKILL.md`, prescribes this arrangement.